**The /revenue-report command in Windsor.ai for Finance gives monthly numbers and works with Stripe alone, doesn't it?**

Neither part is right. In the Windsor.ai for Finance plugin for Claude, `/revenue-report` gives weekly figures: gross revenue, refunds and net revenue, set against the previous period. It can draw on Stripe, PayPal, Braintree, Chargebee, QuickBooks or Xero, which are all six services that the plugin covers through Windsor.ai. The monthly report you may have in mind is `/mrr-report`, a different command that reports monthly recurring revenue and active subscriptions from Stripe or Chargebee.